An IT administrator at a design agency has just been handed a compliance API key and wants to check from a terminal, in one command, that it can list the agency's claude.ai chats before anyone writes real code.

The quickest test is a plain curl call to the List chats endpoint of the Compliance API, `GET /v1/compliance/apps/chats`. He stores the key in the environment variable `ANTHROPIC_COMPLIANCE_API_KEY` and runs:

```bash
curl https://api.anthropic.com/v1/compliance/apps/chats \
    -H 'anthropic-version: 2026-10-21' \
    -H "Authorization: Bearer $ANTHROPIC_COMPLIANCE_API_KEY"
```

Two headers do the work. The first pins the version to `2026-10-21`. The second sends the compliance API key as a Bearer token in the `Authorization` header. No query parameters are needed for this basic call, and a 200 response returns JSON containing chat metadata.